A sales CRM assistant has hundreds of actions, so one tool finds the relevant ones for Claude and returns them as `tool_reference` blocks. The developer added a friendly line, "3 matches found", to that answer and requests began to fail.

In the Claude Messages API, a tool result can't have text, an image or a document beside `tool_reference` blocks. The 400 error contains `cannot be mixed with other content`. Remove the other blocks. Claude doesn't receive them, though a later tool call can return that output.

Async tools add a second case. For a running result (`status: "running"`) or a late result (one after the call's first), the error is ``a `tool_result` that holds a `tool_reference` block``, even if it's the only block. To avoid both errors, answer the call with one final result once the tool has finished, containing only those blocks.